# `bearer` Versus `basic`: A Side-by-Side Comparison for Claude Tag Bundles

Of the four credential types that the Claude Tag API can add, update and delete, two get an access token from another party (`gcp_service_account_key` and `oauth2_jwt_bearer`). The other two, `bearer` and `basic`, send stored values and are compared here. The API is in beta and available to Claude Enterprise organizations only.

| | `bearer` | `basic` |
| --- | --- | --- |
| Mechanism | Adds HTTP headers | HTTP Basic authentication |
| Fields in `auth` | `headers`, a list of `name` and `value` objects | `username` and `password` |
| Secret parts | Each `value` | Both fields |

## Where they agree

Both are selected by `auth.type`, and their fields sit in that same `auth` object:

```json
{"type": "bearer", "headers": [{"name": "X-Api-Key", "value": "YOUR_KEY"}]}
```

```json
{"type": "basic", "username": "YOUR_KEY", "password": ""}
```

Both also trigger a behavior common to all four types. Once Claude's request matches the credential, Claude Tag discards any `Authorization` header that came from Claude. The first object above never mentions `Authorization`, yet the header is removed anyway.

## Where they differ

The second object suits a service that reads its API key from the Basic username. `password` remains required, and an empty string satisfies it.

A `bearer` credential has naming restrictions to respect. A name can appear only once, with case ignored, so `X-Api-Key` and `x-api-key` conflict. These headers can't be set at all: `Host`, `Content-Length`, `Transfer-Encoding`, `Connection`, `Keep-Alive`, `Upgrade`, `TE`, `Trailer`, and anything beginning with `Proxy-`.

Pick `bearer` when a service names a header for its token, and pick `basic` when it asks for HTTP Basic authentication.